**Connector restriction messages don't identify the restricting layer**

The message shown for a restricted connector tool on Claude Enterprise plans is the same whether the limit comes from the organization-wide tool policy, a custom role grant, or both. Members therefore can't tell which layer restricted a tool. To find where the limit comes from, compare the organization-wide policy, set per connector under Organization settings > Connectors, with the member's role grants.